An administrator for a warehouse inventory product wants to try a one-week cleanup of old safety reviews on self-hosted Claude Managed Agents. Her plan is to see what happens and switch the feature off if she dislikes the result.

That plan has no safe exit. Setting `risk_detection.retention_age` deletes risk detection reviews and past checks, and the deletion can't be undone. It begins about a minute after the change is applied. Turning off risk detection doesn't stop it.

A one-week value wouldn't be honored as written either. When `risk_detection.serve` isn't set and the server offers risk detection, any value shorter than `672h` is replaced with `672h`, and data is still deleted. If she has set `serve: true` herself, a value under `672h` keeps the server from starting. She should settle on the retention period before applying it.